**MCP events in Claude Code by plan**

MCP events are a Claude Code feature that, among Claude subscription plans, is available only on Pro, Max, and Ultra. Team and Enterprise don't have it. This differs from Skills from MCP servers, which an organization admin can turn on for Team or Enterprise. The plan rule for MCP events applies when signing in with a claude.ai account.